Before choosing a model to power an agent, check its ID against the supported list. The Opus IDs are `claude-opus-4-5-20251101`, `claude-opus-4-6`, `claude-opus-4-7`, `claude-opus-4-8`, `claude-opus-5`, `claude-opus-5-5` and `claude-opus-5-6`. Sonnet is covered by `claude-sonnet-4-6`, `claude-sonnet-5`, `claude-sonnet-5-5` and `claude-sonnet-5-6`, and Haiku by `claude-haiku-4-5-20251001` and `claude-haiku-5-5`. Fable contributes `claude-fable-5`, `claude-fable-5-1` and `claude-fable-5-2`, while Mythos has `claude-mythos-preview`, `claude-mythos-5`, `claude-mythos-5-1` and `claude-mythos-5-2`. These IDs make up the supported models of the Claude Managed Agents beta.